A freelance translator keeps all her client correspondence in a Fastmail account and wonders whether the AI assistant she uses could work with that mailbox directly, instead of her pasting messages back and forth. The Claude marketplace has a listing for this, called Fastmail, described there as "An MCP server for Fastmail customers and accounts." MCP is an open standard for how AI clients talk to external data and tools, and an MCP server exposes such data and tools to a client like Claude. The listing has an "Add to Claude" button. Fastmail says that once Claude is pointed at its server, Claude carries out requests against the user's real Fastmail account, so the translator would be working with her own mail, calendar and contacts.